**Does it matter which region my KMS key is in? I assumed any region would work for Enterprise Frontier Safeguards.**

It matters. On Claude Platform on AWS, a customer-managed key (your own encryption key) for an Enterprise Frontier Safeguards workspace is created in AWS KMS in the workspace's region. The feature is in beta.

Sequence matters as well. Create the workspace first, because the sample key policy in Anthropic's customer-managed key guide needs the workspace's compartment ID. Next, create the key in that region. Then register it with Anthropic under **Encryption keys** in the **Organization** view of the Claude Console's Data retention page. Only a key that has been both created and registered can be selected under the workspace's **Encryption key** setting. Attaching it is permanent.